# Incident write-up: a stopped agent that kept costing money

**Setting.** A monitoring client watched Claude Managed Agents sessions (beta, header `managed-agents-2026-04-01`) after the team began creating them with async tools. With this setting, the agent makes tool calls from short scripts that it writes, and those scripts can stay open after the agent itself stops.

**Symptom.** An error stopped the agent in one session, yet the dashboard showed no failure. The session went on accruing runtime, and its list cost ended above the session budget.

**Why the failure was missed.** The monitor looked only at `stop_reason` to detect a refusal or a failed turn. Under async tools, a client should read two more signals: `stop_details` on idle events (`stopDetails` in Java and PHP, `StopDetails` in C# and Go) and `session.error` events. The monitor's fallback was to scan `agent.message` events for an explanation, which is unreliable because that event isn't guaranteed for all of the agent's text.

**Why runtime continued.** A refusal or an error halts the agent but not the meter. Runtime accrues as long as open scripts are working, and it can also accrue during a period in which the server has paused them.

**Why the budget was exceeded.** The server compares spending with the budget at two points: ahead of each model request, and whenever a script makes a call. Work that is already open can carry on at the cap, which lets the list cost pass the budget.

**Changes made.**
1. The monitor now reads `stop_reason`, `stop_details`, and `session.error` together.
2. Failure detection no longer relies on `agent.message`.
3. Cost forecasts allow for an amount above the budget.
4. Budgets are still set in the create request, since one can't be added to a session later.